**Q: We've got on-demand transcription working with Zoom Scribe, where someone uploads a file and gets text back. My manager asked what people normally do with those transcripts, and I didn't have a good answer. Any ideas?**

The `scribe` skill in the partner-built Zoom plugin for Claude lists four common downstream uses for on-demand transcription, which is Zoom Scribe's fast mode (one uploaded file, with the transcript expected immediately). They are post-call summaries, ticket enrichment, searchable clip libraries, and internal review or handoff notes. All four start from the transcript JSON that your backend returns after it calls `POST /aiservices/scribe/transcribe`. The skill describes these as downstream uses, meaning work that takes the finished transcript as its input.